Qualia Connect is described in its Claude marketplace plugin listing as the place where real estate agents, lenders and other parties to a closing work with their title company. The listing carries the tagline "Your closings, in conversation." The plugin offered there bears the same name, Qualia Connect, and it links an assistant to a user's Connect account.